A solo developer runs a beekeeping-advice app and keeps a calendar of dates when dependencies might disappear. The entry for Claude Fable 5.2 is blank, so she has been checking by hand every week.

The model's availability details fill it in. Anthropic released Claude Fable 5.2 on November 9, 2026. Its status is Active (latest), and its retirement is set as not sooner than November 9, 2027, one year after release.

That second date is the earliest possible retirement, not a scheduled shutdown: `claude-fable-5-2` will not be retired before November 9, 2027, and no exact end date is given. She can write "earliest retirement: November 9, 2027" in the calendar, drop the weekly check, and plan to review the model's status as that date gets closer.